`useAudioState()` is the audio state hook of `@zoom/videosdk-react`, the React SDK for the Zoom Video SDK. It treats muting and audio capture as separate matters. For mute it returns `isAudioMuted`, `toggleMute` and `setMute`. For starting and stopping audio capture it returns `isCapturingAudio`, `toggleCapture` and `setCapture`, which makes six values in total.

```tsx
const {
  isAudioMuted,
  isCapturingAudio,
  toggleMute,
  toggleCapture,
  setMute,
  setCapture
} = useAudioState();
```